Note entries in the options table of a measured latency search on a Claude API workload carry two pieces of information. First, they name the route that measured the lever, a lever being one candidate change weighed on the eval. Second, where the lever is a trade, they say what the trade gives up. The measurements themselves (the ratio to baseline with its interval, quality and cost per task) sit in the Result column.